**How do I read and change the data controls on a Google provider project with the Anthropic TypeScript SDK?**

Use the beta resource `client.beta.organization.providers.google.projects.dataControls`, where `client` is your Anthropic SDK client. It has two methods, `retrieve` for reading and `update` for changing, and both identify the project by its project number, passed as the first argument.

```ts
// GET /v1/organizations/providers/google/projects/{project_number}/data_controls
client.beta.organization.providers.google.projects.dataControls.retrieve(projectNumber, { ...params });

// POST /v1/organizations/providers/google/projects/{project_number}/data_controls
client.beta.organization.providers.google.projects.dataControls.update(projectNumber, { ...params });
```

The two calls share one path and differ in HTTP method: GET reads the data controls and POST changes them. Each call returns a `BetaGoogleManagedProjectDataControls`, so you work with the same type after a read and after an update.